**Briefing: What Canto had not yet solved in its move to agents**

Canto makes digital asset management software that thousands of organizations use to organize, find, and share brand content. The company has about 260 employees and is backed by JMI Equity. In Anthropic's "Voice of the CEO" customer interview, CEO Wain Kellum described Canto's shift toward an agentic operating model, in which the company's own agents on Claude carry out work across its functions. He also named the questions that were still open.

*How much the agents already did.* By Kellum's account, agents handled half of Canto's support tickets. They picked up some tickets on their own, generating the code and committing it.

*Governance, guardrails, and security.* These three were Kellum's first answer when he was asked what Canto was still figuring out. As agents make real decisions, he said, the company needs to know what guardrails apply and who owns them. He also described agents with access to Canto's systems and data as a new attack surface.

*Hosting.* Kellum said Canto was looking for better ways to host and operate mission-critical agents than running them on its own cloud infrastructure and managing them itself.

*The limit on efficiency.* Kellum ranked the customer experience above efficiency. His words were: "If we over-optimize for efficiency at the customer's expense, we've failed."